**Q: I'm building an agent that has to talk to lots of different apps. If I add Model Context Protocol support, what do I get for that work?**

Your agent needs an MCP client, which is the AI-side half of the Model Context Protocol (MCP). Applications supply the other half, MCP servers, which expose their tools and data. According to Anthropic, once an AI assistant or agent implements an MCP client, it can connect to thousands of MCP-compatible applications and to thousands of MCP servers built by the community. They range from specialized coding tools to enterprise workflow platforms. You do not have to build a custom integration for each one.